**Our desktop-automation bot runs on Amazon Bedrock with the older computer use tool. We're adding a Claude API deployment on Claude Mythos 5.2. Same tool definition in both?**

Not with the older tool. On Claude Mythos 5.2, a `tools` entry of type `computer_20251124` works on Amazon Bedrock and returns a 400 error on every other platform, the Claude API included. For the new deployment, declare `computer_toolset_20260801`, the toolset through which Claude Mythos 5.2 supports computer use. Renaming the entry isn't the whole job: your agent loop, the code that carries out the model's computer actions and returns the results, also has to be updated for the toolset.